**New to Claude Code here. Where do I browse for plugins, and how do I get rid of one I no longer want?**

Browsing happens in the Discover tab. It lists the plugins offered by your marketplaces, which are the shared sources that Claude Code plugins resolve through, and you can search the list and pick what you want.

Removal happens in the plugin panel. Once a plugin is installed, that panel shows everything the plugin added, and it is where you manage the plugin or uninstall it. Before installing anything you find in Discover, check its details, since a plugin runs code on your machine with your privileges.